A wedding photographer named Tomás keeps the files for his portfolio website on an external drive. He asks Claude Code to update the captions on a gallery page, and the edit ends with `EIO: the drive did not confirm that it stored the new content`. He is tempted to reword his request, thinking Claude misunderstood him.

The wording of the request is not what the message is about. Claude Code is reporting that the drive never acknowledged saving the new text, so the drive is what Tomás should inspect.

He needs to check two things: that the drive still has free space, and that it is working properly. Once both checks pass, he makes the change again, for example by asking Claude to redo the caption update. The same advice holds whether he uses the Claude Code CLI, the Desktop app or a cloud session.